**Q: The debug log says `Prefetched repo found at`, so my warm clone is being picked up. Sessions still take ages to start. What now?**

Check whether the clone is shallow, meaning it was built with `--depth`. A Claude Code self-hosted runner (self-hosted environments are in public beta on Team and Enterprise plans) can find your pre-warmed clone and still start sessions slowly when that clone has truncated history.

With a full clone, each session downloads only the commits the clone lacks. With a shallow clone, a session on a branch that forked before the clone's oldest commit downloads that branch's whole history. Rebuild the clone without `--depth`; using `--single-branch` or leaving it off are both fine.